**Claude Platform on AWS: addition of October 14, 2026**

Claude Platform on AWS added support for scheduled deployments on October 14, 2026. Scheduled deployments belong to Claude Managed Agents, so the change concerned developers who use Managed Agents through Claude Platform on AWS. The announcement was about availability: from that date, scheduled deployments could be used on Claude Platform on AWS.